Claude Code settings downloads happen when Claude Code runs outside Claude Desktop, meaning in a terminal, an IDE, or a script. It downloads the organization's settings at sign-in, at each start, and every hour while a session is open. In a Claude Desktop third-party (Desktop 3P) deployment, Anthropic records these downloads while the **Report desktop usage to this organization** switch is on, for members whom the organization allows to sign in from Claude Code.